The Zoom Video SDK subscribes to video with a per-user Canvas or Pipe, and its object hierarchy is at most 5 levels deep, according to the Windows singleton hierarchy guide in the partner-built Zoom plugin (anthropics/knowledge-work-plugins). A Canvas lets the SDK draw the video, and a Pipe delivers raw frames. The Zoom Meeting SDK uses per-user renderers instead and reaches at most 4 levels. For share subscription the guide lists one route for both SDKs: the callback's `IZoomVideoSDKShareAction`.